A data engineer named Sofia lets colleagues supply the list of abilities her Python agent may use. One of them typed a pattern, the job crashed at launch, and she needs to know which exception type to expect.

The Python version of the Claude Agent SDK, from 0.2.129 onward, raises `ValueError` when an entry in the `skills` list can't work as an exact name of an Agent Skill (a `SKILL.md` package Claude can invoke). The message states which rule was broken. Passing `skills=["docs:*"]` produces:

```text
ValueError: Invalid skill name 'docs:*': wildcard-suffix names are not allowed; list each skill by its exact name.
```

`query()` rejects the list before it starts the Claude Code process. Versions before 0.2.129 didn't perform this check. Sofia can handle `ValueError` around her `query()` loop and show colleagues the message, which tells them to give exact names.